A failed meeting join in the Zoom SDK on Windows shows up as code 100000400, and an unauthorized SDK on Windows shows up as code 8. The mobile entries are named constants: being in a meeting is `MEETING_STATUS_INMEETING` on Android, and success is `MobileRTCMeetError_Success` on iOS. These platform-specific values are listed in "SDK Logs & Troubleshooting", a reference in the Zoom plugin from Anthropic's knowledge-work-plugins repository.